A follow-up question after one Claude model handed a request to another raises the matter of what to replay as history. The previous assistant turn is returned to the Messages API with the marker of that handover left where it was. The marker is the `fallback` block, created by server-side fallback, the beta feature that reruns refused requests on another model. Streaming adds a condition: when the first model had already produced part of the response, specific blocks have to be dropped from the replayed turn.